**My understanding is that Swagger in the Claude marketplace only flags APIs that break our standards, and fixing them is left to us. Correct?**

No, the listing claims more than that. The Claude marketplace entry for Swagger says it can "automatically standardize and fix non-compliant APIs," where non-compliant refers to APIs that fail an organization's governance policies. Repair is therefore part of what it describes, alongside validation. The same sentence of the listing adds a publishing side: Swagger can create, manage and publish documentation portals and API definitions. By the listing's account, both correcting an API and publishing its documentation can be done through natural conversation.